A teaching fellow preparing an orientation handout wants to show new clinic students what they will copy out of an intake write-up when a client has a date coming up.

In Anthropic's claude-for-legal legal-clinic plugin, the `/legal-clinic:client-intake` skill formats each deadline as a fenced code block, with every field pre-populated from the intake:

```
/legal-clinic:deadlines --add
  case=[case slug or client-last-name-keyword]
  type=[response|hearing|statute-of-limitations|discovery|cure-period|filing-window|notice|other]
  description="[one-line description of what is due]"
  due=[VERIFY — student + supervisor compute from triggering event]
  source="[triggering event + statute/rule cite, e.g., 'UD complaint served 2026-05-04, CCP § 1167']"
  owner=[student name]
  warnings=[14,7,3,1]
```

Her handout can walk through seven fields. `case` holds a case slug or client-last-name keyword, `type` the kind of deadline, and `description` one line on what is due. `due` holds the date or a verify marker. `source` gives the triggering event plus the statute or rule cite, `owner` names the student, and `warnings` is set to `[14,7,3,1]`.